`client.beta().messages().toolRunner(...)` is the last of three parts in a Claude Java SDK tool-runner setup (beta). It registers, through `addTool`, a `BetaRunnableTool` whose lambda returns `BetaToolResultBlockParam.Content`, and that tool reads its input from an annotated class.

```java
@JsonClassDescription("Search documents for relevant information")
static class SearchDocuments {
    @JsonPropertyDescription("Search query")
    public String query;
}

BetaRunnableTool searchDocuments = BetaRunnableTool.of(SearchDocuments.class, input ->
    BetaToolResultBlockParam.Content.ofBlocks(List.of(
        BetaToolResultBlockParam.Content.Block.ofText(
            BetaTextBlockParam.builder().text("...").build()))));

void main() {
    AnthropicClient client = AnthropicOkHttpClient.fromEnv();
    BetaToolRunner runner = client.beta().messages().toolRunner(MessageCreateParams.builder()
        .model(Model.CLAUDE_OPUS_5_6)
        .maxTokens(1024)
        .addUserMessage("Search for information about the climate of San Francisco")
        .addTool(searchDocuments)
        .build());
}
```